**Building one side question on another in Claude Code**

A new side question in a local Claude Code terminal session can refer back to one you asked a moment ago, because Claude is given the 20 most recent side exchanges along with the conversation itself. That carryover ends when you clear the exchanges or quit Claude Code. It applies to the dismissible overlay in the terminal, which is where answers to the `/btw` command are displayed.